**A large library with procedures silently missing**

Farah, a platform administrator, keeps 80 instruction folders in a shared repository. Her agent lists many of them but never the release checklist, and no error appears anywhere.

She has hit a cap in Claude Managed Agents (beta `managed-agents-2026-04-01`). On Anthropic-hosted `anthropic_cloud` environments, a session that mounts a GitHub repository scans the root `.claude/skills/` directory for skills, one folder with a `SKILL.md` each, and announces them in the agent's system prompt. Only the first 64 skill directories are announced. Directories past that number are dropped without an error, so 16 of Farah's 80 never reach the agent at session start.

A repository with a large skill library should keep the skills that sessions rely on early and few. Farah prunes folders her sessions do not need, creates a new session, and asks the agent which skills are available.